A `workspace_id` in the provider block does not pick the workspace for most credentials on the Claude API. The argument is optional in the Anthropic Terraform provider (beta); the credential determines the workspace, and the provider stops if the two differ. One exception exists from provider version 0.2.0: an API key that isn't scoped to a workspace acts in the workspace that `workspace_id` names. Admin API keys are excluded from that exception.